A client that seeds a Claude Managed Agents session with three messages through `initial_events` and wants to log each one's ID will find nothing to log in the create response, which omits the events. They do exist by then: all three were stored in the order given, each with a server-assigned ID, before the response came back. One more call retrieves them, `sessions.events.list(session.id)`.